An engineer whose company reaches Claude through a cloud provider may wonder whether replies can still be held to a JSON schema. On Microsoft Foundry they can. The same goes for Claude Platform on AWS, Amazon Bedrock and Amazon Bedrock (bedrock-runtime), and for Claude Models on Google Cloud in both the Google managed and the Anthropic managed form. The feature in question is structured outputs, and its status on every one of those platforms is stable, just as on the Claude API.